# Design Note: Tuning What Claude Duet Brings to You

The Claude app waits until you open a chat and work on something alongside Claude. Claude Duet (research preview), a separate proactive agent, starts conversations itself: it sends a short brief each morning, keeps tabs on your connected apps during the day, and messages you when something needs your attention.

## What arrives in the main thread

| Message | What it contains |
|---|---|
| Morning brief | The items in your email and calendar that most need attention, and it can start first steps such as drafting replies for review |
| Task updates | Progress on its work and follow-ups on threads that have gone quiet |
| Something it noticed | Findings from checks of your connected apps, made every few hours between tasks |
| Approval request | An important action it is about to take, awaiting your approval |

## Check the starting context

Your context is the foundation that Claude Duet works from. After connecting your tools, ask "What do you know about me and my work?" or "Based on my last few weeks of work, what do you think my priorities are?" Fix the errors in its answer and supply what is missing.

## Give feedback with a reason

Claude Duet can save notes about your preferences, so it becomes more tuned to you over time. State the context or rationale along with the preference, which lets it judge future cases:

> "This could have waited until the morning brief. Vendor updates only matter to me when a date or a price changes."

The first sentence corrects one message, and the second gives a rule for later vendor updates. During the research preview, Claude Duet may still misread a thread or miscalibrate what is urgent.